Consider two projects on Claude Platform. The first turns a brief into email copy in one response, and its developers want low-level control. The second is a complex agent that keeps working for a long time. The first project fits direct model access, which is what the Messages API provides. The second fits a prebuilt agent harness that runs on managed infrastructure, and that product is Claude Managed Agents.